Bus riders text a transit bot to ask which line reaches a stop, and they expect a quick reply. The prompt has long included "answer directly without deliberating," and replies were fast. Since the move to Claude Fable 5.2 they lag, so the developer is tempted to repeat the line in capitals.

The control to use is the effort parameter, which sets how deeply the model thinks. Claude Fable 5.1 usually follows a line like that one, but in Anthropic's testing it didn't stop Claude Fable 5.2 from thinking at `medium` effort and above, and the default effort is `high`. The developer should delete the line and choose a lower effort level. Turning thinking off isn't possible: adaptive thinking is always on for Claude Fable 5.2, and `thinking: {type: "disabled"}` returns a 400 error.